# Lab Exercise: Inspecting Candidate Credentials for Claude API Federation

Anthropic's Workload Identity Federation (WIF) authenticates SPIFFE workloads to the Claude API. In this lab, the federation issuer uses `discovery` mode with the `issuer_url` `https://oidc-discovery.prod.example.com`. Decide whether each credential is ready to present.

**Background.** Every SPIFFE workload has a stable ID shaped like `spiffe://<trust-domain>/<path>`. SPIRE issues it on demand through the Workload API as a JWT-SVID, a regular signed JSON Web Token. The JWT-SVID spec puts the SPIFFE ID in `sub`, the caller supplies `aud` when fetching, and Anthropic additionally requires `iss` and `iat`.

| | Type | `sub` | `iss` | `iat` |
|---|---|---|---|---|
| A | JWT-SVID | `spiffe://prod.example.com/reporter` | `https://oidc-discovery.prod.example.com` | present |
| B | JWT-SVID | `spiffe://prod.example.com/reporter` | `spiffe://prod.example.com` | present |
| C | JWT-SVID | `spiffe://prod.example.com/reporter` | `https://oidc-discovery.prod.example.com` | missing |
| D | X.509-SVID | not applicable | not applicable | not applicable |

Tokens A to C were fetched with the audience `https://api.anthropic.com`.

**Answers**

- **A is ready**, given a federation rule that matches its SPIFFE ID. All four claims are in order.
- **B is not.** Its `iss` names the trust domain. The claim must equal the registered `issuer_url`, which in `discovery` mode is the public URL of the OIDC discovery endpoint. In SPIRE, correct `jwt_issuer` on the server.
- **C is not.** The JWT-SVID spec doesn't mandate `iat`, but Anthropic does. SPIRE sets it automatically; another SPIFFE implementation must be configured to populate it.
- **D is not.** WIF accepts JWT-SVIDs only, so this workload has to fetch one.